Listing files with a wildcard, as in `ls *.ts`, no longer interrupted Claude Code to ask for approval once release 2.1.111 shipped, since read-only bash commands with glob patterns were exempted. Commands that begin by changing into the project directory, in the form `cd <project-dir> &&`, received the same treatment. In both cases the thing no longer triggered is the permission prompt.